A newly appeared Access Transparency event may carry an index that no published checkpoint (signed log statement) in Anthropic's beta transparency log reaches yet. For a short while this is normal. The scheduled `axt-verify run` command notes such an event and carries it forward, completing verification on a later run when a covering checkpoint exists. The allowance is 24 hours, after which the event is failed. In the `axt-verify` report, an event waiting in this state is labeled pending.